**Q: New to Claude workload federation. I want one rule to cover every job whose subject starts with `team-a/`, and also to require a custom claim. How does the matching work?**

Set the Workload Identity Federation (WIF) rule's `subject_prefix` to `team-a/*`. Anthropic compares that field with the `sub` claim of your identity provider's JWT, and only a trailing `*` makes it a prefix match. Any other value, including `team-a/` alone, is an exact match. The comparison is case-sensitive, so `Team-A/build` would not match `team-a/*`.

The custom requirement goes in the rule's `claims` map. Every key in that map is compared against the top-level JWT claim of the same name. When an exchange is denied, decode the token and check `sub` and each of those keys.